**Q: Claude in Chrome always checks with me before it sends an email or submits a form, correct? I'd like to see things before they go out.**

Don't count on it always checking. Whether Claude in Chrome asks for approval before clicking "send," "publish," "post," "submit," or similar action buttons depends on your request and your permission mode. The actions involved include sending emails, posting to social media, submitting forms, and messaging others on your behalf. To review them first, say so in your prompt, and consider switching the permission mode to Manually approve. In the extension's classic side panel, that mode is called Ask before acting.